Some facts in a clinic case only look damaging, and whether they truly hurt the client depends on what the state's law says. An `[UNCERTAIN: ...]` flag marks that situation in memos built by `/legal-clinic:memo`, the memo skill of the legal-clinic plugin in Anthropic's claude-for-legal GitHub repository. The flag appears among the weaknesses, which are harmful-seeming facts whose seriousness the student has to judge. The companion list of strengths holds helpful-seeming facts, and testing those is likewise left to the student.